A site reliability engineer needs Claude to query the monitoring API from a Slack channel. Her first idea is to paste the token into the thread, or have Claude save it to a file in its workspace.

Claude Tag has a design that makes this unnecessary. Credentials an organization provisions are kept in a separate credential store. They aren't held in the proxy itself, and they aren't placed in the sandbox where the thread's session runs. When an outbound request matches a rule, Agent Proxy, the network layer between the sandbox and any external host, retrieves the credential from the store. It injects the credential at request time, at the boundary outside the sandbox.

She should have the token provisioned as a credential, naming the monitoring host. In an Anthropic-hosted environment, it then travels only to the named hosts.